**I'm reconciling Access Transparency log entries against the Activity Feed. Should "in the log, missing from the feed" trigger an alert straight away?**

Not immediately. Anthropic appends an event to the transparency log (the beta, append-only signed record read through the Compliance API) first, and the Activity Feed serves it afterward. For a brief period an entry can therefore exist with no counterpart on the feed, and that gap does not count as a discrepancy. Let your reconciler check again before it raises anything.

This ordering doesn't make the log an early preview. An event is appended only when it has become eligible to be served, so nothing is revealed ahead of time. Access Transparency events show up on the Activity Feed within 2 business days of the access.